**What Claude can see in enterprise search, and who sees the conversation**

Enterprise search, available on Claude for Work (Team and Enterprise) plans, is a project named "Ask Your Org" in which Claude searches an organization's tools through connectors, the integrations that link Claude to services such as Slack or Google Drive.

Three conditions limit the data that Claude can access within this project. The data must come from a connector that the user has individually added and authenticated to. The user must have permission to view it in the original system. It must also be potentially relevant, based on the user's search queries.

The second condition is the reason results are called permission-aware. Two employees of one organization will not necessarily see the same search results, since each is shown only what they may access in each connected system.

A user's search history is not visible to other people. Conversations in the search project stay private to the user unless the user chooses to share them manually, which is how other Claude conversations work too. One qualification applies on Enterprise plans: conversations there follow the organization's data retention policies.

Search results are retained with the chats that they belong to, so deleting a conversation deletes its search data. An Enterprise organization may have custom data retention policies that cover all conversations, those in the search project included. The organization Owner is the person to ask for details.